architect and builder are two components of the Timebase Atlas plugin on the Claude marketplace. architect designs a domain ontology or shared library from a confirmed domain summary or brief; it inspects existing domains and libraries over the Atlas MCP tools and reuses library vocabulary. builder executes an approved ontology or library plan over the Atlas MCP write tools. It creates the domain or library, adds imports, and defines entity types, enumerations, properties and data types.